A mandatory container like `{ "items": [...] }` around every array returned by a Model Context Protocol (MCP) tool would make responses more complex than needed and would clash with how APIs are commonly designed. It would also stop a schema from directly validating the real response structure, even though array validation is already covered by JSON Schema. On these grounds the wrapper requirement was weighed and turned down in SEP-2106, the Final MCP proposal created 2026-01-06.